Email is how Anthropic delivers its decision to a company that applied from a software vendor's link, and the review can take several weeks. Meeting the program requirements may be slow too, so a company planning to use the beta Enterprise Frontier Safeguards program on its Claude requests should start on them while it waits. For the expected timing of the decision, and for any item that needs an answer or another attempt, the place to look is the application's page in the Verification Portal.